A memory version (`memver_...`) is an immutable snapshot recorded each time a memory changes in a Claude Managed Agents memory store, the public beta collection of text documents that persists across sessions. Writes the agent makes under the store's mount at `/mnt/memory/<store-name>/` are persisted back to the store and generate these versions. They do so in the same way as `memories.update` calls made from the host side.